To summarise interface confidence in one number, the three per-program scores are averaged into a figure called "all three". Each of those scores is ipSAE (Dunbrack, 2025), read from whichever of the two chain directions is lower, and comes from the best of five seeds for that program. This is how the Binder Gauntlet screen, built on two ESMFold2 configurations and Protenix, rates a binder. When it was back-tested on PD-L1, every binder was folded from sequence only, without any similarity filter.